Instruction following and output quality are two approval dimensions for Agent Skills, the packaged workflow instructions given to Claude. Instruction following measures whether Claude carries out the Skill's instructions accurately. Skipped validation steps and use of the wrong libraries are example failures. Output quality measures whether the Skill yields correct, useful results, and a generated report with formatting errors or missing data is an example of failing it. Enterprises should gate deployment on both.